Sonnet at medium effort with auto caching on is the starting configuration that the Claude Cookbook's cost optimization guide (August 9, 2026) uses when it combines Claude API cost levers. It was picked as the cheapest setup from the model and effort sweep that cleared all ten eval tasks: in the saved run it scored 10/10 in both trials at $0.0500 and $0.0494 per task. Agent loops are nondeterministic, so someone running the same notebook locally may find that a different configuration is the cheapest one to pass.